D&B Risk Analytics is a plugin from Dun & Bradstreet that appears in the Claude marketplace at claude.com/marketplace/plugins/dnb-risk-analytics. The listing carries an "Add to Claude" link, and the plugin's tagline reads "Execute risk workflows powered by the D&B Commercial Graph™". Dun & Bradstreet names the D&B Commercial Graph™ as the source of the relationship-aware business context that the plugin's risk workflows draw on.